**Checking whether an external key is in use**

Archiving a workspace does not release its external key config in the Claude API (beta): the data stays encrypted under that config, so the workspace still counts as using it. Only deleted workspaces drop out of the count. If at least one live or archived workspace encrypts with the config, the status reads `"attached"`, and otherwise it reads `"unattached"`. That status is the `type` inside the config's `attachment` field.